Keyword research, competitor research, backlinks and site audits are four search engine optimization (SEO) tasks that a Claude user can take on with one marketplace plugin, and its listing says it covers other tasks too. The same plugin connects with integrations such as Google Search Console and Google Analytics. It is called OpenSEO, and it is listed in the Claude marketplace on claude.com.